**The `anthropic-version` header on List External Keys**

`anthropic-version` is an optional string header accepted by the Claude API's beta List External Keys endpoint, `GET /v1/organizations/external_keys`. Anthropic's example calls set it to `2026-10-21`. That same value appears in the examples for `api.anthropic.com`, for Claude Platform on AWS and for Google Cloud (Anthropic managed), even though each of the three authenticates differently.

```bash
-H 'anthropic-version: 2026-10-21'
```